**Lecture notes: one Claude model, several price points**

Effort is a level you set per request on Claude Platform, and it places a single model at different points between cost and intelligence. A fair comparison therefore lists model-and-effort pairs. It prices each pair in cost per completed task on your own traffic, because failed attempts are billed like successful ones.

*One step on Claude Opus 5.5.* On Anthropic's SWE-bench Pro subset, priced as a customer is billed, Opus 5.5 solved 87.4% of tasks at `low` and 92.8% at `medium`, its default. Each solved task went from $0.12 USD to $0.22 USD. These scores cannot be compared with the public leaderboard.

*More steps, on a narrower set.* Of the subset's 478 problems, 463 have reference solutions that also pass with no network access. On those 463:

| Model | Effort | Solved | Per solved task |
| --- | --- | --- | --- |
| Claude Opus 5.5 | `medium` (default) | 93.1% | $0.22 USD |
| Claude Opus 5.5 | `high` | 95.5% | $0.30 USD |
| Claude Opus 5.5 | `xhigh` | 96.5% | $0.75 USD |
| Claude Fable 5.2 | `low` | 94.6% | $0.39 USD |
| Claude Fable 5.2 | `high` (Messages API default) | 96.3% | $1.39 USD |
| Claude Fable 5.1 | `high` (default) | 92.4% | $1.17 USD |

*Points to take away from the table.* Fable 5.2 turned down to `low` solved more problems than Fable 5.1 at its default, for about a third of the cost. This is why a stronger model at lower effort belongs among the candidates: it can finish with less work and recover much of its per-token premium. Opus 5.5 turned up to `xhigh` drew level with Fable 5.2 at `high` for a little over half the cost, and at similar pass rates Opus 5.5 was the cheaper model on these problems.